A second-year teacher reads a math standard and cannot tell whether her exit questions should test understanding, calculation or word problems.

Anthropic's `k12-check-for-understanding` skill, in the k12-teacher-skills repository, settles this "aspect of rigor" from the standard's own verbs. Its math reference tells Claude that *understand*, *explain* and *represent* mean **conceptual**; *fluently*, *compute* and *solve* mean **procedural**; and *use … to solve real-world problems* means **application**. A standard spanning two aspects is **Mixed**, and Claude says which item covers which.

The teacher finds the label in the meta block, the summary rows written for her, under `Rigor`. The label matters because it drives three later choices: the item format, the representation used, and what a good distractor (a wrong answer choice) looks like.